One million tokens of context, provided by default, and up to 128K tokens of output are the size limits that Anthropic lists for Claude Opus 5.5. A third specification accompanies those two numbers: adaptive thinking, which on this model is always on and cannot be disabled. Developers planning long inputs or long responses on Opus 5.5 work within the 1M context window and the 128K output ceiling.